A Claude Code extension that misbehaves in VS Code calls for two actions before any more specific fix, and they come in a fixed order. First, go to the Extensions view and update the Claude Code extension. Second, reload the window: press `Ctrl+Shift+P` on Windows or Linux, or `Cmd+Shift+P` on a Mac, to bring up the Command Palette, then choose the command named **Developer: Reload Window**.